**Any real examples of medical researchers using Claude?**

One example comes from Sydney. Scientists at the Garvan Institute of Medical Research are working with Claude to try to understand what causes disease and to turn what they learn into new medicines. Anthropic features their work in a piece titled "How AI is being used in medical research."

The effort has two linked aims: first understanding the causes of disease, then using that understanding as the basis for new medicines. Anthropic describes these as goals that the Garvan Institute scientists are trying to reach with Claude, and the work is ongoing.